**Q: Checking my reading: `platformKeys` in the TRES batch mutation is stringified JSON, not a nested object?**

Correct. According to the `tres-wallets-upload` skill in the TRES Finance plugin for Claude Code, an exchange account's `platformKeys`, the variable that carries its credentials in the `updateBatchInternalAccounts` mutation, is a JSON string and not an object. It is built from `field.mapping` to value pairs, where `mapping` is the key that the `exchangeRequiredFields` query returns for each credential field and the value is what the user supplied. The inner quotes are escaped, as in this example:

```json
"platformKeys": "{\"api_key\": \"...\", \"api_secret\": \"...\"}"
```

On-chain wallets go through the same mutation but do not include `platformKeys`.